`approval_required` points to Anthropic, while `workspace_policy_violation` points to your own organization. Either can appear in `error.details.error_code` when the Claude Admin API refuses to attach a customer-owned Amazon S3 bucket to a workspace for Enterprise Frontier Safeguards (EFS, beta). The first says that the organization lacks Anthropic's approval to turn off Anthropic Human Review. The second says that the organization's policy refuses the request, for example because the policy requires that review. Unless the `message` lists saved changes, the failed request changes nothing.